An Access Transparency event can show that an Anthropic reviewer viewed a message while no separate decryption entry matches that read. Short-term key caching explains the gap: with customer-managed encryption keys (CMEK), keys are cached briefly during operation, and one human read need not create its own entry. Anthropic's use of the key, as opposed to each individual read, is what appears in the cloud key management service (KMS) audit log, such as CloudTrail, Cloud Audit Logs, or Azure Monitor.